**Q: Does Claude's effort level get configured once on the Python client, like a global setting?**

It travels with each Messages API request, in the field `output_config.effort`, and the level you send governs that entire request. With the Python SDK:

```python
client = anthropic.Anthropic()

response = client.messages.create(
    model="claude-opus-5-6",
    max_tokens=4096,
    messages=[{"role": "user", "content": "Compare REST and GraphQL for a mobile app"}],
    output_config={"effort": "medium"},
)
```

Effort controls how many tokens Claude spends, trading thoroughness against efficiency. The feature is always on for models that support it, so nothing needs enabling first. A request that omits the field still has an effort level: it runs at the default of whichever model you named, and those defaults are not identical across models.